**Client-identifying information and the ask-first rule**

Client-identifying information, such as client names and case notes, may be entered into a nonprofit's organization Claude account (Team or Enterprise) within that nonprofit's AI use policy. The policy template in Claude Academy's nonprofit tutorial lists it as an "ask-first" item. Ask-first work is legitimate but higher-stakes, so a staff member brings the use case to the policy owner before starting, and the two agree on guardrails. Health and disability details are a separate case and stay out without the HIPAA-ready version of Claude, which only Enterprise plans offer.